**Worked example: opening an office egress firewall for a claude.ai Team plan**

Priya administers a network that denies outgoing connections by default. Her colleagues are about to start using claude.ai on a Team plan, and two developers also need Claude Console and the Claude API.

*Step 1: pick the right list.* Anthropic labels its addresses from its own point of view. Its outbound addresses are the ones it connects from when it reaches a customer system such as an MCP server, and its inbound addresses are the ones a customer's network connects to. Priya's users are making the connections, so she needs the inbound list, even though her firewall calls the traffic outgoing. Both lists are fixed and don't change without notice, although some traffic uses other addresses.

*Step 2: add the destinations.* The same addresses serve the Claude API, Claude Console and claude.ai, including Team and Enterprise plans:

```text
160.79.104.0/23
153.61.224.0/22
2607:6bc0::/48
```

The first two are IPv4 and the third is IPv6. They would not apply to API requests made through Claude Platform on AWS or Claude Models on Google Cloud (Anthropic managed), which her developers don't use.

*Step 3: check an existing rule.* The firewall already accepts connections from `160.79.104.0/21` to the company's MCP server, and `160.79.104.0/23` lies inside that block. The overlap is intentional, but a rule for one direction doesn't cover the other, so Priya still adds the new rule.

*Step 4: allow the sign-in check.* Claude Console and claude.ai load resources from other hosts that the three ranges don't cover. Sign-in loads a browser check from hCaptcha and can fail when that check is blocked, so she also allows `hcaptcha.com` and `*.hcaptcha.com`.